`container.skills` is where a Claude Messages API request lists the Agent Skills it uses. Agent Skills are packages of instructions and resources that extend Claude, and each one listed there is identified by two fields, `type` and `skill_id`. The request must also include the code execution tool, because that tool's container is the place where the Skills run.